**My Claude Tag allow entry lists only GET, yet a DELETE went through. Bug?**

*I thought naming the methods in an allow entry guaranteed that everything else to that host was refused.*

Probably not a bug. Listing methods in an allow entry that names the host is the right way to let only some methods through in the Claude Tag API (beta, Claude Enterprise organizations only):

```json
{
  "match": {"hosts": ["example.com"], "methods": ["GET"]},
  "action": {"type": "allow"}
}
```

The limit has an exception, though. A method missing from that list still goes through if a credential or another allow entry matches the request. Look for a Bundle credential or a second allow entry that matches your `DELETE`, for example one whose `methods` is `null` and therefore covers every method.